Claude Code GitLab CI/CD (beta) has three AWS-side prerequisites when it runs on Amazon Bedrock. The first is an AWS account with Amazon Bedrock access to the desired Claude models. The second is GitLab configured as an OIDC identity provider in AWS IAM, so that AWS can trust the OIDC tokens GitLab issues to its jobs. The third is an IAM role with Amazon Bedrock permissions and a trust policy restricted to the GitLab project and refs.